**Is update access enough to pause a deployment and resume it later?**

Being allowed to edit a deployment is not sufficient on Claude Models on Google Cloud (Anthropic managed). Pausing goes through `POST /v1/deployments/{deployment_id}/pause`, resuming through the matching `/unpause` route, and starting a run through `/run`. Google Cloud IAM checks a dedicated permission on each one instead of `deployments.update`. An operator who pauses and resumes needs both `deployments.pause` and `deployments.unpause`, and triggering a run takes `deployments.run`. The User and Admin roles bundle all of them.